**Say one of the red rectangles in a validation image lands on top of some label text. What is Claude supposed to do in the research-agent demo's PDF skill?**

It goes back and corrects the data. Validation images show the bounding boxes from `fields.json` drawn on each page of a non-fillable form, with red for entry areas and blue for labels. If any rectangles look wrong, FORMS.md in the research-agent PDF skill (anthropics/claude-agent-sdk-demos) tells Claude to fix `fields.json`, regenerate the validation images and verify again. This is a loop and not a single retry: the instruction is to repeat the process until the bounding boxes are fully accurate.